**How will the trace be laid out for sandbox tools?**

*I'm planning saved searches in our tracing backend for a Claude Managed Agents self-hosted sandbox. Flat list of spans, or some hierarchy?*

There's a hierarchy. Every work item the worker handles gets one OpenTelemetry span named `anthropic.environment.work`, and the spans for tool calls are nested beneath it. Searching on that name gives you one entry per work item.

Nothing shows up until two conditions hold. A tracer provider must be registered in the process of the SDK environment worker (Python, TypeScript or Go), because that process is what emits the spans. The sandbox must also be able to reach your tracing backend over the network, and in a self-hosted environment that egress depends on your own VPC or firewall.